**The long-task run in a Claude Fable 5.2 migration**

The long-task run is the third step of migrating to Claude Fable 5.2, after setting `effort` and reviewing carried-over prompts. Run your longest agentic tasks and write down each place where the model:

- stops early
- asks for approvals it doesn't need
- goes quiet
- delegates more than the task needs
- adds to existing code where you wanted it restructured

These notes determine which prompt fixes you apply afterward.